A section that is missing from a member's organization settings on a Claude Enterprise plan can be explained by role configuration. For someone with the "Custom" role, the settings display only the areas their permissions cover. A member without the Privacy permission, for example, isn't shown Data and privacy. The visibility of each section follows the admin permissions granted by that member's custom roles.